**How to score a territory in Claude Cowork, following Travis Bryant's method**

Travis Bryant, Head of US Mid-Market GTM at Anthropic, used Claude Cowork to give each of his 4,000 accounts a propensity score, a rating that helps the assigned account executive prioritize a territory. He says none of his prompts were technical. These steps follow what he did.

1. **Define the rubrics with Claude.** Bryant wrote two, each with five dimensions, one for tech accounts and one for industries accounts. His tech dimensions were agent opportunity, internal transformation, AI commitment, white space against existing spend, and industry fit.

2. **Fit the second rubric to its accounts.** For industries, his dimensions included knowledge-worker density, which he says can be very high at law firms and lower in manufacturing because so many employees are on the shop floor. Another was public AI commitments, measured by mentions on the company's open jobs page.

3. **Tell Claude the dimensions and run a test territory.** Then check the output.

4. **Adjust the weights in plain English.** Bryant's example instruction was "I think D4 is probably weighted a little heavy; bring it down a bit".

5. **Run the next territory.** This completes the pattern he describes: dimensions, test, check, adjust, next.

6. **Point Claude Cowork at the account list once the rubric is set.** In Bryant's project it ran overnight through all 4,000 accounts, one by one. It drew on deep web research, Salesforce data and BigQuery data, and for every dimension it produced both a numerical score and a written rationale.